**Claude 3 Haiku and comparative latency (July 2024)**

Claude 3 Haiku was the Claude model with the fastest comparative latency as of the evaluation recorded in the Claude Cookbook retrieval augmented generation (RAG) guide, published July 2, 2024. Comparative latency ranks a model's speed relative to the other Claude models. Both the reference answer and the generated answer in that evaluation named Claude 3 Haiku, and the ranking belongs to that date.